Does grading in Claude Managed Agents get to look things up with the agent's web tools? It does not. Finding pages (`web_search`) and reading a URL (`web_fetch`) are capabilities of the agents doing the work, subject to their domain lists. No allow-list setting changes this for grading, because the component that runs without the web tools altogether is the outcome grader.